`CreateUserProfileEnrollmentUrl` authorizes `POST /v1/user_profiles/{id}/enrollment_url` on Claude Platform on AWS. It belongs to a group of six user profile IAM actions under the `aws-external-anthropic` prefix. The other five cover these routes:

- `CreateUserProfile`: `POST /v1/user_profiles`
- `ListUserProfiles`: `GET /v1/user_profiles`
- `GetUserProfile`: `GET /v1/user_profiles/{id}`
- `UpdateUserProfile`: `POST /v1/user_profiles/{id}`
- `DeleteUserProfile`: `DELETE /v1/user_profiles/{id}`

All six are account-scoped, the same as `ListWorkspaces`. A policy statement that sets `Resource` to a workspace ARN grants none of them, so the statement must use `Resource: "*"`.